**Q: What has Allianz said about working with Anthropic?**

Allianz, a large EMEA insurance company that uses Claude Platform, is quoted on Anthropic's Claude enterprise solutions page: "With this partnership, Allianz is taking a decisive step to address critical AI challenges in insurance. Anthropic's focus on safety and transparency complements our strong dedication to customer excellence and stakeholder trust." Claude Platform is Anthropic's offering for building with the Claude API. Alongside the quotation, Anthropic's page reported 90% week-over-week growth in Allianz's company-wide deployment, with rapid global adoption.